Two minutes was supposed to be the ceiling. A developer at a print-on-demand shop set `httpx.Timeout(120)` on the Python loop that checks her poster-layout agent, yet one call behind the office proxy stayed blocked all afternoon without raising anything.

She is polling Claude Managed Agents events over raw HTTP, and that timeout does not cap total time. In `httpx` and in `requests`, settings such as `httpx.Timeout(120)` or `timeout=(5, 60)` act as per-chunk read timeouts, which reset every time a byte arrives. Neither library has a built-in total wall-clock timeout.

A trickling response can therefore block the call indefinitely. Heartbeats, a wedged chunked-encoding body or a misbehaving proxy can each cause it. She can enforce a deadline in her own code, or switch to the preferred route, the SDK's `client.beta.sessions.events.list()`, which handles timeout and retry.